**Getting a project featured on Claude's channels**

A feature on Claude's social channels or in Claude's marketing is a possibility for work that was built with Claude. The step that a builder takes is to share the project, after which it can be considered; Anthropic offers consideration rather than a promised placement. This invitation is part of the Claude Community, described at claude.com/community.